The basic access permissions of Claude's Microsoft 365 connector are five scopes requested during authentication with a work or school account. `User.Read` signs the user in and reads the user profile. `openid` allows sign-in with an organizational account. `offline_access` maintains access to data. `email` lets the connector view the email address, and `profile` lets it view basic profile information.